Eight columns are shared by consent rows and contract rows in an exported post-closing integration tracker: id, counterparty, contract_type, required_consent, pa_deadline, status, assigned_to and notes. Consent rows add obtained_date, for nine columns in total. Contract rows instead add name, annual_value, assignment_mechanism and tier, for twelve. These column lists come from the CSV format of Mode 5 (`--export`) in the integration-management skill of Anthropic's corporate-legal plugin, found in the claude-for-legal repository.